**Google Cloud projects**, found in the Verification Portal under **Programs** > **Enterprise Frontier Safeguards**, is where enrollment starts for the project that calls Claude. EFS is in beta on Claude Models on Google Cloud (Google managed). The platform turns its project on there, or asks its account team if the project isn't listed. It then asks the Anthropic account team to have Google enroll the project. Once that team confirms, the platform turns on `aiplatform.googleapis.com`, enables its models in Model Garden, and waits 15 minutes before sending requests.